Lucía works in a monorepo with deeply nested service folders whose names she never quite remembers. Whenever she wants to point her coding session at another folder, she opens a second terminal, finds the path, copies it and pastes it back.

Claude Code's `/cd` command can spare her that detour. Claude Code 2.1.206, released July 9, 2026, added directory path suggestions to `/cd`. The suggestions match the behavior of `/add-dir`, another Claude Code command that takes a directory path, so anyone used to path suggestions there finds the same thing in `/cd`.

To use it, Lucía types `/cd` in her Claude Code session and takes the path from the suggested directories instead of pasting one in. If no suggestions show up, `claude --version` tells her whether her installation predates 2.1.206.